**Q: Our team has been looking at fast mode on Claude Opus 4.6 for a while. My understanding is that when Opus 4.7 was added, the commercial terms didn't change. Do I have that right?**

You do. When Anthropic added Claude Opus 4.7 to fast mode on May 12, 2026, its changelog said that pricing, rate limits, and access were the same as for fast mode on Claude Opus 4.6. Fast mode is the research preview that produces output much faster at premium pricing, so Opus 4.7 carried the same premium that applied to Opus 4.6. Access to fast mode on Opus 4.7 was by waitlist, according to that entry, which was marked Beta and applied to API accounts.